# "But it says Linked": a pairing session

Two engineers were looking at a `403 user_profile_not_billable` from the Claude API. Their app uses linked billing, the Claude Platform OAuth beta that charges requests to a customer's Claude organization.

**Dana:** The profile shows as **Linked**, and we're authenticating as the app's operator service account. Why the refusal?

**Ravi:** That label doesn't guarantee billing. Did we turn off operator-only authentication?

**Dana:** Last sprint, yes.

**Ravi:** Then the service account can't bill a customer by itself anymore. Only the customer's own access token can. Resend with their token, and refresh the OAuth tokens first if it has expired.

**Dana:** And if the refresh fails?

**Ravi:** If it returns `invalid_grant`, or we hold no refresh token at all, we link the customer again.

Dana refreshed the tokens and resent the request. The same error came back.

**Dana:** They created their organization this morning. If they had no money, wouldn't we see a `402`?

**Ravi:** Only if billing were set up. An organization with billing but no credit gets `402 linked_organization_spend_limit_reached`. A new one can link before billing exists, and until then it gets this `403`. Ask them to buy credits at platform.claude.com/spending/billing, then send it again.

**Dana:** Right after they pay?

**Ravi:** You can, but a purchase can take some time to apply. If either of those two errors shows up, wait and try later.

**Dana:** Suppose it still fails tomorrow, with a correct request and an eligible, funded organization.

**Ravi:** Then the cause is on Anthropic's side of the glass, and we can't see it. We pull a refused request's ID from our logs and send it to Anthropic support. Companies with an Anthropic account team can send it there instead.